A user or model should see each request from an MCP server once, and the client should answer it once, even when repeated `tasks/get` polls of an asynchronous task keep listing that request as outstanding. The recommended (SHOULD) way to achieve this is to remember the keys already seen and already answered, and to skip repeats from one poll to the next. Those keys belong to the task's `inputRequests` field. The advice appears in SEP-2663, the Model Context Protocol Tasks Extension proposal of 2026-04-27, over which the current specification takes precedence.